**Writing an escalation to your Anthropic account team about the Safety Cases API**

Some Safety Cases API failures end with your Anthropic account team, but each has checks that come first. A message read, in what follows, is a request to read a flagged message.

**404 on every message read.** Compare your requests with the limits on message reads and try again later. On Claude Platform, also confirm that you sent an access token for flagged messages. If the errors continue, raise two possible causes with the account team: Anthropic hasn't turned on message reads for your organization, or your organization no longer has Anthropic's approval to turn off Anthropic Human Review.

> Every message read still returns 404. Our requests are within the limits on message reads, and we retried later. Are message reads turned on for our organization? Do we still have approval to turn off Anthropic Human Review?

**400 on a message read.** Look at `error.details.error_code`. The value `cmek_key_disabled` identifies your customer-managed key as what refused the read, and `storage_bucket_unreadable` identifies your bucket. Fix that cause and retry before you write.

> Message reads returned 400 with `storage_bucket_unreadable`. We fixed the bucket and tried again, and the error continues.

**Cases to handle yourself.** When every request of any kind fails with 400, check that the Compliance API is on and that each request includes the `anthropic-version` header. When only some message reads return 404, check the limits and retry later, since that error can be temporary. A single message that remains unreadable calls for investigating it another way.